Ben's MCP server runs at `https://localhost` with a certificate he generated himself. He told his browser to trust it and can open the server's URL there, but the MCP Inspector's web client still fails to connect and shows only a generic fetch error.

The browser's trust decision plays no part here. Every MCP Inspector client connects to servers from Node. That includes the web client, whose connection comes from its backend and not from the browser tab. A server with a self-signed or privately issued certificate therefore fails until Node itself trusts the certificate.

The preferred fix is Node's `NODE_EXTRA_CA_CERTS` variable, pointed at a PEM file that holds the issuing CA certificates or the self-signed certificate itself:

```bash
NODE_EXTRA_CA_CERTS=./localhost-cert.pem mcp-inspector --web
```

Node reads the file once at startup, so Ben relaunches the Inspector.